**`requires_action`: accepted and rejected events**

`requires_action` is a stop reason on an idle event, and it doesn't end the turn. In that state a Claude Managed Agents session with async tools accepts a `user.message`, optionally followed by a `system.message` in the same request. Some requests still get a 400; examples are a `user.define_outcome`, and a `user.message` sent together with a `user.interrupt`. A `user.message` also gets a 400 when the session is at its budget. In Python:

```python
message = {"type": "user.message", "content": [{"type": "text", "text": "Use staging."}]}
client.beta.sessions.events.send(session.id, events=[message])
```